**Why WSL and shell behavior can shift after a one-key policy**

WSL sessions and shell commands in Code sessions can work differently in Claude Desktop once a device receives a profile or policy through device management. The profile doesn't need to mention either of them, and a single unrelated key is enough. One case arises when an administrator pushes a minimal policy just to restrict file downloads from SSH hosts and WSL. A policy containing nothing except `remoteFileDownloads` (read by version 5.1231.0 and later) still brings those changes to the device.